The org-planning skill in Anthropic's human-resources plugin (repository anthropics/knowledge-work-plugins) lists five trigger phrases in its description: "org planning", "headcount plan", "team structure", "reorg" and "who should we hire next". It is not limited to those exact words. The description also says the skill should trigger when the user is thinking about team size, reporting structure or organizational design.